# Managing an Organization from Code: The Claude Admin API in the SDKs

The Admin API is the part of the Claude Platform that manages an organization itself: its people, workspaces, and credentials. On August 26, 2026, it became available in the `ant` CLI and in seven SDKs: Python, TypeScript, C#, Go, Java, PHP, and Ruby. In the SDKs it appeared under the namespace `client.beta.organization`.

The coverage falls into three informal groups. People and structure included organization info, members, invites, workspaces, and workspace members. Access included API keys, service accounts, and workload identity federation issuers and rules. Rate limits and customer-managed encryption keys completed the list.

Two kinds of credential worked, each read from its own environment variable:

| Credential | Variable |
|---|---|
| Admin API key | `ANTHROPIC_API_KEY` |
| `org:admin` OAuth token | `ANTHROPIC_AUTH_TOKEN` |

The release left gaps. Usage and cost reports stayed curl-only, and so did the user-management and analytics endpoints for Claude Enterprise.

The Claude Enterprise gap invites confusion, because "members" and "invites" appear on both sides of it. A week earlier, on August 19, 2026, the user-management endpoints for Claude Enterprise (claude.ai) organizations had left beta. They handled members, invites, groups, and custom roles. From that date the header `anthropic-beta: ce-user-management-2026-07-13` was no longer required on group and custom-role requests, although requests that included it were accepted unchanged.

Beta status and SDK support were therefore separate matters in August 2026. The Claude Enterprise user-management endpoints were out of beta yet reachable only with curl, while the SDK surface sat under a namespace containing the word `beta`. A script that assigns custom roles in a claude.ai organization would have used curl, with no beta header needed.